**Every quarter I report on how our holdings did. Is Claude only useful for researching new ideas, or can it review what we already own?**

Claude has a workflow for exactly this. The portfolio performance review workflow analyzes an existing portfolio to create performance reporting for quarterly reviews. Its output is an interactive dashboard suitable for internal review or client reporting.

Claude Academy illustrates it with a concentrated technology portfolio, but the approach scales to any holdings where data is available. Like Claude's other financial workflows, it runs in three phases (Retrieve, Analyze, Create), starting with performance and fundamental data for all holdings, and it assumes you have a project workspace and the necessary data integrations enabled.